`deny_message` is an optional string field of the `user.tool_confirmation` event in Claude Managed Agents (beta, Claude API), the event that approves or denies a pending tool execution. It provides context for a denial and holds at most 10,000 characters. The field is permitted only when `result` is `"deny"`.

```json
{
  "events": [
    {
      "type": "user.tool_confirmation",
      "tool_use_id": "<id of the agent.tool_use event>",
      "result": "deny",
      "deny_message": "Do not delete files in this directory."
    }
  ]
}
```